A language-learning app sends subscriber messages to Claude with barely any instructions. The developer wants each message sorted for the support team and worries that nothing in the prompt says sorting, rather than replying to the customer, is the job.

A ticket routing prompt for the Claude API handles this by giving Claude a clearly defined role. The prompt opens by naming that role and its task:

```
You will be acting as a customer support ticket classification system. Your task is to analyze customer support requests and output the appropriate classification intent for each request, along with a one-sentence summary of the request.
```

After the ticket text, it describes the analysis expected:

```
Please carefully analyze the above request to determine the customer's core intent and needs. Consider what the customer is asking for or has concerns about.
```

Together these lines cast Claude as a classifier that studies the ticket to find the customer's core intent and needs.